**What happens to a plugin version once it's no longer allowed in claude.ai?**

Some background first: in a Claude Enterprise organization, a plugin version whose content scan failed can be allowed in claude.ai, and the Plugins API can then show that scan in `content_scan` as `completed` with `warn`.

When the version stops being allowed, the Plugins API reports the verdict of the version's newest completed scan. The effect on members follows from that verdict. If this is the served version (the one members receive) and the scan now reads `fail` or `unknown`, the plugin is withheld from members. No earlier version is served in its place. You can read the current result with `GET /v1/organizations/plugins/{plugin_id}/versions/{version}`.